Unit tests for a hotel group's access viewer need realistic sample data. The developer has to cover the case where a Claude role may run one particular tool of a connector, and she has been guessing at the field names.

In a Claude Enterprise organization, the Admin API endpoint `GET /v1/organizations/rbac_roles/{rbac_role_id}/permissions` (scope `read:members`) returns that case in this shape:

```json
{
  "type": "rbac_role_permission",
  "resource": {
    "type": "connector_tool",
    "connector_id": "mcpsrv_01WxYzAbCdEfGhIjKlMnOp",
    "tool_name": "search_tickets"
  },
  "action": "use"
}
```

The `resource` names what the permission applies to. Here its type is `connector_tool`, with `connector_id` identifying the connector and `tool_name` identifying the tool. The `action`, `use`, is what the role is granted on it. A connector tool is only one kind of resource. Rows can also refer to the organization's product features, a connector OAuth scope, one connector, or every connector, so the parser should check `resource.type` before reading `tool_name`.